**How the API notices that a later turn changed a setting**

Later requests in a server-held Claude conversation are compared with a record of the fields that aren't allowed to vary, called fixed fields. Message threads (beta) keep this record as a fingerprint, alongside the conversation that goes to the model and the first (create) request's `system` and `tools`. When the comparison fails, the error message lists the fields that differ, so the client can either restore the stored values or start a new thread with the new ones. The response has status 400 and the code `thread_fingerprint_mismatch`.